"If I connect our accounting software to an AI assistant, will I get everything, or only a few features?" The finance manager at a small logistics firm has this question about stub, the accounting plugin in the Claude marketplace on claude.com.

The listing for stub answers it directly: "Do any accounting operation via MCP, if it's possible in the application it's possible by AI." MCP is the route by which the AI reaches stub's operations. By the listing's claim, then, the measure of what the AI can do is the stub application itself: an operation that is possible there is also possible by AI. The manager can compare that claim with the tools named on the same page, which include adding journal lines with `add_journal_line`, creating assets with `create_asset` and removing expenses with `delete_expense`.